# Decision guide: changing a member's access with the Claude API Organization endpoints

The Claude API's beta Organization endpoints offer several ways to act on one person's membership, and the right call depends on the outcome you want.

**You need to find the person first.** List Users, `GET /v1/organizations/users`, returns the organization's members. With a user ID in hand, Get User, `GET /v1/organizations/users/{user_id}`, retrieves that one member.

**The person stays but needs a different organization role.** Call Update User, `POST /v1/organizations/users/{user_id}`, which updates a member's organization role.

**The person should no longer belong to the organization.** Remove User, `DELETE /v1/organizations/users/{user_id}`, removes the member.

**The person stays but must be signed out.** Sign Out User, `POST /v1/organizations/users/{user_id}/sign_out`, signs a member out of Claude everywhere and leaves their organization membership in place. Its reach extends past your organization: it ends their sign-in sessions and removes their trusted devices wherever they use Claude, other organizations and individual plans included. The OAuth tokens issued to them for this organization end too, so apps such as Claude Code must sign in again.

**The change concerns one workspace.** Workspace membership has its own endpoints, addressed by workspace ID:

```
GET    /v1/organizations/workspaces/{workspace_id}/members
POST   /v1/organizations/workspaces/{workspace_id}/members
GET    /v1/organizations/workspaces/{workspace_id}/members/{user_id}
POST   /v1/organizations/workspaces/{workspace_id}/members/{user_id}
DELETE /v1/organizations/workspaces/{workspace_id}/members/{user_id}
```

In order, these are List Workspace Members, Create Workspace Member, Get Workspace Member, Update Workspace Member and Delete Workspace Member.